**Can I ship Anthropic's example host allowlist as is?**

*The sample URL policy for the beta browser toolset (Python and TypeScript SDKs) allows listed hosts over `http` and `https`. Good enough for production?*

No. The example isn't production grade, and getting your `navigate` URL check ready for production is your responsibility. It needs much more in areas such as these:

- Clicked links, submitted forms, redirects, and requests a page makes by itself. Only your driver sees them.
- Hostnames and URLs taken from page content, which an attacker can choose.
- Parsing each URL as the browser does, instead of finding the hostname with a plain string split.
- URL schemes, which the SDK doesn't check.
- Egress rules on the container, for what no URL check can see.